**Why a 15,000-token loop allowance is rejected**

A request that offers Claude 15,000 tokens for an agent loop fails with a 400 error, and switching to another supported model, say from Claude Sonnet 5.6 to Claude Opus 4.8, changes nothing. All supported models share a 20,000-token minimum. This Claude Messages API fragment falls below it:

```json
{"task_budget": {"type": "tokens", "total": 15000}}
```

The field to raise is `task_budget.total`, written `taskBudget.total` in the Java and PHP SDKs and `TaskBudget.Total` in the C# and Go SDKs. It belongs to task budgets, a beta feature that requires the `task-budgets-2026-03-13` header.